**Midpage Legal Research: an overview**

Midpage Legal Research is a plugin listed in the Claude marketplace. It connects Claude to four bodies of US legal material: case law, statutes, regulations and agency guidance. The plugin is meant for legal research and for litigation work, and anyone who wants to use it needs a Midpage account.

Court opinions are one of the plugin's main materials. Claude can look for them in three ways: by the legal issue they address, by citation, or by keywords. A lawyer who already knows the citation of a decision can ask for that decision directly, while one who knows only the question in dispute can start from the issue.

Finding an opinion is followed by reading it closely. Through Midpage Legal Research, Claude can analyze case law, examine the reasoning in it and retrieve quotations that support a point. Those quotations come with links to the documents they were drawn from.

The plugin covers both federal and state law, and it supports identifying governing standards, meaning the legal tests or rules that control a question.

The marketplace listing also describes what the research is for. It says users can "develop arguments and draft briefs, motions and legal memoranda grounded in primary law." The sequence therefore runs from locating opinions, through analyzing them and collecting linked quotations, to written work product.